**Q: One command for a full Quality Supervisor check of a Qase project?**

Yes, the plugin includes this command:

```
/quality-report
```

The Claude marketplace listing for Quality Supervisor describes it this way: "Run a full Quality Supervisor sweep on a Qase project and produce a consolidated quality report." The result is one combined report on the project.

The command is listed separately from the plugin's eight analysis components, such as `analyzing-test-coverage` and `triaging-test-failures`, which each address one kind of question. It is also separate from `reporting-quality-pulse`, which builds the visual "Quality Pulse" report card for a chosen period.